**Modeling an account briefing as fields**

To turn a customer-account briefing into data, an agent needs slots for the account's identifier, a health rating ("healthy", "at-risk" or "upsell-opportunity"), a confidence level ("high", "medium" or "low"), lists of positive and risk signals, and a recommended play. Anthropic's agent-sdk-workshop captures these for its account-intelligence agent, written with the Python Claude Agent SDK, in a structured-output schema against which the model's JSON is validated. The dataclass is named `AccountBriefing`:

```python
from dataclasses import dataclass, field

@dataclass
class AccountBriefing:
    account_id: str
    health: str
    confidence: str
    positive_signals: list[str] = field(default_factory=list)
    risk_signals: list[str] = field(default_factory=list)
    recommended_play: str = ""
```